**Code review: a Helm repair runbook for a Claude Enterprise MCP tunnel**

A teammate submitted a runbook for switching a Helm install of an MCP tunnel to the certificate authority (CA) that setup added. The draft began with these lines and then asked an Owner to revoke the old CA immediately:

```bash
kubectl -n mcp-tunnel get secret mcp-tunnel -o jsonpath='{.data.ca\.crt}' | base64 -d > ca.crt
kubectl -n mcp-tunnel rollout restart deployment/mcp-tunnel
```

**Comment 1: the restart is unconditional.** Keep the first line, then verify `tls.crt` from the same Secret against `ca.crt` with OpenSSL 3, and chain the restart behind the result:

```bash
kubectl -n mcp-tunnel get secret mcp-tunnel -o jsonpath='{.data.tls\.crt}' | base64 -d |
  openssl verify -no-CApath -no-CAstore -CAfile ca.crt &&
  kubectl -n mcp-tunnel rollout restart deployment/mcp-tunnel &&
  kubectl -n mcp-tunnel rollout status deployment/mcp-tunnel
```

The `&&` operators keep a failed check from restarting the deployment.

**Comment 2: warn about the redirect.** Anyone who runs the first line in a directory that already holds a `ca.crt` loses that file.

**Comment 3: the revocation comes too early.** The old CA stays until the tunnel passes a tool call test. After that, use the procedure for revoking an unused certificate, and identify the old CA as the one absent from your list of CAs in use.

**Comment 4: cleanup is missing.** Have an Owner (Owner or Primary Owner in claude.ai) revoke each still-unrevoked setup token for this install under **Setup tokens**, and delete the `tunnel-setup` Secret if it exists.

**Comment 5: state the scope.** On a research preview tunnel, the runbook applies from release 3.0.0 onward.